**We run Claude Code on Bedrock with telemetry turned off. My understanding is that we get streaming tool execution anyway. Correct?**

Correct, provided you are on Claude Code 2.1.154 or later. Streaming tool execution had previously been behind a feature flag, and that release made it always enabled, including when telemetry is disabled and on Bedrock, Vertex and Foundry. Your setup gained a shortcut in the same version too. Pressing `←←` to open the agents view began working on Bedrock, Vertex and Foundry, and also with telemetry disabled.